Who decides what Anthropic keeps from the requests an application sends to Claude via Microsoft Foundry? Anthropic does, by configuring it one Azure subscription at a time. An organization with several subscriptions therefore has a configuration for each to ask about. Either your Microsoft seller or your Anthropic account team is the place to ask about a subscription's retention settings.